**Editing for an upgrade without breaking the running release**

An unsupported setting stops the old release of self-hosted Claude Managed Agents from starting. For that reason, release-specific changes go only into the new release's files, ahead of the maintenance window, except where an item directs otherwise. Placement depends on the kind of value. Kubernetes chart values sit outside the server settings block, while server settings go in `compose.config.yaml` on Docker Compose or, on Kubernetes, in the server values file under `server.config`.